**Q: If I only ask for more workspace on the worksheet, the lesson plan and observation template are left alone, yes? Asking about k12-lesson-plan-creation.**

Yes. Under the revision rules in Anthropic's `k12-lesson-plan-creation` skill, a change aimed at one document stays in that document. The skill's two examples are "more workspace on the worksheet" and "add a column to the observation grid." Shared content works differently. A problem, the exit ticket or vocabulary registered in `shared` within `lesson.json`, the lesson's common baseline file, is edited there once, and every document that pulls it follows identically.